# Raw Video and Raw Audio Compared in the Zoom Video SDK for Linux

The Zoom Video SDK for Linux delivers captured video and captured audio as two different object types, `YUVRawDataI420` and `AudioRawData`. The comparison below draws on the Zoom plugin's Video SDK Linux guide.

| Aspect | Video: `YUVRawDataI420` | Audio: `AudioRawData` |
|---|---|---|
| Format | YUV I420 | 16-bit PCM |
| Buffers | `GetYBuffer()`, `GetUBuffer()`, `GetVBuffer()`, optional `GetAlphaBuffer()` | `GetBuffer()` |
| Size | `GetStreamWidth()`, `GetStreamHeight()` | `GetBufferLen()` |
| Timing | `GetTimeStamp()` | `GetTimeStamp()` |
| Other properties | `GetRotation()`, `IsLimitedI420()` | `GetSampleRate()`, `GetChannelNum()` |

A video frame is split across separate Y, U and V planes, with alpha as an optional extra, while an audio object returns its PCM data in one buffer. Both types carry a timestamp under the same method name. The rotation reported for a video frame takes one of four values: 0, 90, 180 or 270.

Video capture is arranged per user. The application writes a subclass of `IZoomVideoSDKRawDataPipeDelegate`, such as one named `VideoEncoder`, and subscribes it to that user's video pipe:

```cpp
user->GetVideoPipe()->subscribe(ZoomVideoSDKResolution_720P, new VideoEncoder());
```

That subclass gets each frame in `onRawDataFrameReceived`, and it learns through `onRawDataStatusChanged` whether the status is `RawData_On` or `RawData_Off`.

For audio, the guide adds a conversion step. Captured PCM can be turned into an MP3 file with this ffmpeg command:

```bash
ffmpeg -f s16le -ar 32000 -i output.pcm output.mp3
```